**Q: My hands are usually busy when a question pops into my head. Can I just talk to Claude on my MacBook? And a coworker on Linux wants the same thing.**

On your Mac, yes. The Claude desktop app has quick entry, a small Claude window that appears over the app you're in, and you can speak to it. Turn the feature on in Settings first. After that, press Caps Lock, say what you need, and press Caps Lock again.

Your coworker can't do this yet. The Caps Lock method is for Mac, and dictation isn't available on Linux yet, where the desktop app is in beta. Apart from that exception, voice and dictation work on the web, on the phone, and in the desktop app.